Domain fronting and similar techniques can potentially bypass the network allowlist you configure for a Python Agent SDK sandbox, such as the names in `allowedDomains`. The reason lies in how enforcement works: the requested hostname is what gets checked, and TLS connections are not terminated or inspected by default. This is the behavior of Claude Code's built-in sandbox proxy. For a setup that does terminate TLS, the secure deployment guidance describes configuring a TLS-terminating proxy.